**I always wire up my event handlers before connecting to anything. Does the same hold for a Zoom Video SDK session on macOS?**

Yes, according to the macOS Lifecycle Workflow page in the Zoom plugin for Claude, a partner-built plugin in Anthropic's knowledge-work-plugins repository. The app initializes the SDK and its delegate/event bridge before joining. In the flowchart this appears as "Initialize SDK", then "Attach delegates", then "Join session". The numbered sequence combines the first two into step 2, "Initialize SDK and delegate/event bridge", and follows with step 3, "Join session with user identity." The delegates are therefore attached by the time the app joins, and the join is made with a user identity.